The onboarding checklist of a utility-billing assistant tells each water company, "Anthropic will email you if your key or storage breaks." The vendor offers Enterprise Frontier Safeguards (EFS), and several water companies hold their own key or bucket.

That promise names the wrong recipient. When a key is revoked or disabled, or a bucket fails its daily check, Anthropic usually emails the vendor's organization and not the customer. Passing the news on is the vendor's job: it tells the water company that holds the key or bucket, and that company fixes the failure in its own cloud account.

The checklist needs one more line, because the email alone can't be counted on. The vendor asks each customer with its own bucket to check that new objects keep arriving.